Setting a default permission policy for the agent toolset in Claude Managed Agents (beta) takes three nested builders in Java. The outermost is the toolset, `BetaManagedAgentsAgentToolset20260401Params`. Its `.defaultConfig(...)` method expects the middle layer, a `BetaManagedAgentsAgentToolsetDefaultConfigParams`. Inside that, `.permissionPolicy(...)` receives the policy itself, and the auto policy is written in the Anthropic Java SDK as `BetaManagedAgentsAutoPolicy.builder().build()`.

```java
var defaults = BetaManagedAgentsAgentToolsetDefaultConfigParams.builder()
    .permissionPolicy(BetaManagedAgentsAutoPolicy.builder().build())
    .build();
// then: BetaManagedAgentsAgentToolset20260401Params.builder().defaultConfig(defaults)
```